**Self-check: which organization creates the user profiles?**

User profiles attribute Claude requests to end customers, and each cloud platform has a rule for the organization that creates them. Mark each statement true or false, then read the answer.

**1. A team on Claude Models on Google Cloud (Google managed) must use a Claude API organization.**
False. A Claude API organization is the standard home, but an organization on Claude Platform on AWS is also allowed. Amazon Bedrock has the same two options.

**2. Choosing Claude Platform on AWS for those profiles has no drawback.**
False. Profiles held there don't always report restrictions or bans in their enforcement fields. The limit applies whether the profiles serve Claude Platform on AWS itself, Amazon Bedrock, or the Google managed platform.

**3. A Claude in Microsoft Foundry deployment hosted on Anthropic needs an organization on the Claude API for its profiles.**
True. Microsoft Foundry lacks the `/v1/user_profiles` endpoints. For a deployment hosted on Azure, speak with your Anthropic account team before sending any IDs.

**4. On Claude Models on Google Cloud (Anthropic managed), you create profiles with an API key.**
False. You authenticate with Google Cloud credentials and create the profiles in your organization on that platform, using either the latest version of its SDK client or the organization-level base URL.

**5. That same Anthropic managed setup can begin without linking anything.**
True, on the condition that the profiles were created in your organization on that platform.